While prototyping a shared travel planner, a developer decodes the login token's payload and trusts the email inside. Nothing in his code confirms who produced the token.

The ID token in Sign in with Claude (beta) is a JSON Web Token: a set of claims about the user, signed by Anthropic. Its signature should be verified with a JWT library, which needs two inputs. One is the keys, which are Anthropic's public keys at the `jwks_uri` listed in the discovery document. The other is the signing algorithm. The planner must allow only the algorithm its app uses, and must not accept the whole list that the discovery document offers. That algorithm is ES256 unless the app was switched to RS256. He never switched, so he configures the library to accept ES256 alone.